**Credentials when one MCP tunnel has several installs (Claude Enterprise)**

An MCP tunnel in Claude Enterprise can be served from more than one cluster or host. Each location runs its own install of the tunnel stack, and any connected tunnel client can receive a request. Organizations use this arrangement to keep the tunnel serving when one cluster or host stops, or to move the tunnel by adding an install and later removing the old one. Two kinds of credential call for planning, and the advice for them points in opposite directions.

Connect tokens should be kept separate. The recommended practice is one connect token for each install. The benefit appears at revocation time: an Owner can revoke the token of a single install, and the remaining installs stay connected because they hold different tokens. A shared token complicates a removal, since it has to be kept until the removal is finished and then replaced on the installs that remain.

Certificate authorities (CAs), in contrast, are a scarce resource, because a tunnel holds at most two of them. The count grows with the way installs are set up: every install that uses a setup token adds a CA to the tunnel. One such install takes one of the two places, and a second takes the other.

Added Docker Compose hosts work differently. Setup is not run on an added host, which uses the server certificate and CA of the first host, meaning the host that was set up first.